Apps calling `claude-haiku-5-5`, `claude-sonnet-5-5`, `claude-sonnet-5-6`, `claude-opus-5`, `claude-opus-5-5`, or `claude-opus-5-6` should plan for requests that a safety classifier declines, and so should apps on `claude-mythos-5`, `claude-fable-5`, `claude-mythos-5-1`, `claude-fable-5-1`, `claude-mythos-5-2`, or `claude-fable-5-2`. These twelve are the models that Claude Platform lists as supported for refusals and fallback, where fallback means resending the declined request to a different model.